**Test plan: a Python helper that prefills Claude Opus 4.5**

The function under test sends a multiple-choice question to the Claude Messages API with a prefill, which is an `assistant` message placed last in `messages` for Claude to continue.

```python
import anthropic

PREFILL = "The answer is ("

def ask(model, question):
    return anthropic.Anthropic().messages.create(
        model=model,
        max_tokens=1,
        messages=[
            {"role": "user", "content": question},
            {"role": "assistant", "content": PREFILL},
        ],
    )
```

The prefill stops immediately before the letter, so the letter is the first thing Claude writes. The sample question is "What is Latin for ant? (A) Apoidea, (B) Rhopalocera, (C) Formicidae", and the model is Claude Opus 4.5 (`claude-opus-4-5-20251101`), which is deprecated on Anthropic-operated platforms.

| Case | Expected result |
| --- | --- |
| Shape of the reply | A `message` object with role `assistant` and a `content` array of blocks |
| Text of the reply | The `text` value is `C`, with no copy of the prefill |
| Reason for stopping | `stop_reason` is `max_tokens`, not `end_turn` |
| Token count | `usage.output_tokens` is `1` |
| Full sentence | Joining `PREFILL` and the `text` value in code gives `The answer is (C` |
| Same call with `claude-opus-5-6` | A 400 error |

The final row reflects the general rule. Claude 4.5 and earlier models accept a prefill unless they are retired on the platform being used, and all other models, Claude Opus 5.6 among them, reject it.

One limit belongs in the helper's docstring: `max_tokens=1` fits only a one-letter answer. A variant that expects a longer answer must raise `max_tokens`.